# Briefing: where escalation-flagger gets its context

**What it is.** Escalation-flagger is a skill in the Commercial Counsel Plugin (commercial-legal) in Anthropic's anthropics/claude-for-legal repository. It matches a contract issue to the team's written escalation matrix, identifies the approver and drafts the request for approval, which spares the lawyer a "hey do you have a sec" message at 5pm.

**The main file.** The matrix comes from `## Escalation` in the practice profile, `~/.claude/plugins/config/claude-for-legal/commercial-legal/CLAUDE.md`. Claude is instructed to tell the user when that section is absent or vague. The plugin's cold-start interview should have recorded it; if it didn't, the practice profile has to be edited.

**The workspace setting.** The skill also checks `## Matter workspaces` in the practice-level CLAUDE.md, which governs whether work is organized by matter. Three situations follow:

- `Enabled` is `✗`. This is the default for in-house users. The skill uses practice-level context, and the matter machinery stays invisible.
- Workspaces are enabled and no matter is active. Claude asks: "Which matter is this for? Run `/commercial-legal:matter-workspace switch <slug>` or say `practice-level`."
- Workspaces are enabled and a matter is active. Claude loads that matter's `matter.md` for matter-specific context and overrides, and it writes outputs to `~/.claude/plugins/config/claude-for-legal/commercial-legal/matters/<matter-slug>/`.

**The boundary between matters.** The skill tells Claude never to read another matter's files unless `Cross-matter context` is `on`.